The Claude Cowork Product Guide divides work among three Anthropic products under the tip "Know when to hand work off." According to the guide, Claude Cowork is best for file-and-context work across tools. Production code across a repo (a code repository) should be handed off to Claude Code. For quick factual questions or conversational thinking, the guide describes Claude.ai as lighter weight.